**One logging helper for streamed and non-streamed request IDs?**

*My helper takes a message and prints `_request_id`. Will it work for every call in the Anthropic TypeScript SDK?*

Only for some. Most methods, `client.messages.create()` included, attach `_request_id` to the top-level object they return. Nested objects lack it, and so does a message assembled from a stream. With `client.messages.stream()`, the ID sits on the stream as `stream.request_id`, which you read inside a `text` event handler or after `finalMessage()` resolves.

```typescript
const stream = client.messages.stream({
  max_tokens: 1024,
  messages: [{ role: "user", content: "Hello, Claude" }],
  model: "claude-opus-5-6"
});
await stream.finalMessage();
console.log(stream.request_id);
```

Have the helper accept the ID itself, and let each call site pass `message._request_id` or `stream.request_id`.